Step 3 of the `/written-consent` skill, part of the corporate-legal plugin in Anthropic's claude-for-legal repository, is the drafting step. It supplies a standard template for a unanimous written consent, the document by which a board or committee approves an action in lieu of a meeting. The template is a baseline. Claude is told to use the company's house format and to adapt the standard structure so that it matches exactly the precedent consent, or the seed consent format when no repository is connected.